Noor runs enablement at a software company on a Claude Enterprise plan and wants to invite the people who already use the GitHub connector to mentor others. Her current export shows a headcount per connector but no way to tell who those members are.

Get Connector Usage returns a `user_id` field on each row only when the request grouped by `user_id`. The value is a tagged user identifier such as `user_...`. Noor adds the grouping and narrows the results to one connector:

```bash
curl -g 'https://api.anthropic.com/v1/organizations/analytics/connectors?group_by[]=user_id&filter[]=connector_name:github' \
    -H 'anthropic-version: 2026-10-21' \
    -H "Authorization: Bearer $ANTHROPIC_API_KEY"
```

Her API key must have the `read:analytics` scope. The rows now break usage out per member. To look at one person later, she can pass the same tagged id back in a `user_id` filter. Without `group_by[]=user_id`, the field does not appear.